**Self-test: three spot-the-mistake exercises on Managed Agents files in Java**

Each exercise uses the Anthropic Java SDK with a Claude Managed Agents session (beta) held in `session`.

**1.** A developer inspects the session's resources, meaning its attached files and repositories:

```java
for (var entry : client.beta().sessions().resources().list(session.id()).data()) {
    System.out.println(entry.asFile().id());
}
```

*Answer.* The entries form a discriminated union, and some may be GitHub repositories. Call `asFile()` only after `isFile()` returns true, and use `isGitHubRepository()` followed by `asGitHubRepository()` for the other variant. Either variant then gives `id()` and `_type()`.

**2.** While looping over the session's file list, a developer saves each downloadable `entry` into the directory `outDir`:

```java
try (var download = client.files().download(entry.id())) {
    Files.copy(download.body(), outDir.resolve(entry.filename()), StandardCopyOption.REPLACE_EXISTING);
}
```

*Answer.* The download call is right, including its namespace: `client.files()` downloads, even though the list came from `client.beta().files()`. The target path is the mistake. The filename was picked by the agent or the uploader, so the file should be written under its ID:

```java
try (var download = client.files().download(entry.id())) {
    Files.copy(download.body(), outDir.resolve(entry.id()), StandardCopyOption.REPLACE_EXISTING);
}
```

**3.** A job lists the session's files at the instant the session goes idle, finds no output, and reports that the agent wrote nothing.

*Answer.* The conclusion comes too early. A few seconds can pass between the session going idle and its output files showing up in the session-scoped list. The job should wait briefly and list again before reporting an empty result.